**Q: I assumed the advisor tool's model list is the same everywhere, so Claude Mythos Preview should be fine on Google Cloud too. Right?**

No, the lists differ by platform. Claude Mythos Preview appears in the advisor tool's list for the Claude API, but it is absent from the list for Claude Models on Google Cloud (Anthropic managed).

The advisor tool lets an executor model ask a higher-intelligence advisor model for strategic guidance mid-generation. Its Messages API beta on the Anthropic-managed Google Cloud platform supports six Fable and Mythos models:

- Claude Fable 5.2
- Claude Mythos 5.2
- Claude Fable 5.1
- Claude Mythos 5.1
- Claude Fable 5
- Claude Mythos 5

If you want a Mythos model with the advisor tool there, the listed versions are 5.2, 5.1 and 5.